# Five mistaken beliefs about the Anthropic Python SDK

**"If a response field is `None`, the Claude API sent `null`."** A documented field also reads as `None` when the API omitted it. The Pydantic response model's `model_fields_set` tells you which happened: when `"stop_sequence" not in response.model_fields_set` is true, the field never arrived. A `None` value whose name is in the set was null.

**"`.with_raw_response` never loads the body until I ask."** Deferred reading is the behavior of `.with_streaming_response`, which waits for a call such as `.read()` or `.iter_lines()`. `.with_raw_response` reads the entire body as the request is made. Its one exception is a method that streams its result, as with `stream=True`.

**"The `with` block around a streaming response is a matter of style."** It is required, because it makes sure the response gets closed:

```python
from anthropic import Anthropic

client = Anthropic()

with client.messages.with_streaming_response.create(
    max_tokens=1024,
    messages=[{"role": "user", "content": "Hello, Claude"}],
    model="claude-opus-5-6",
) as response:
    print(response.headers.get("request-id"))
    for line in response.iter_lines():
        print(line)
```

This code streams the HTTP body under your own control. Receiving Claude's output as events is a different feature.

**"Debug logs hold only metadata."** After `export ANTHROPIC_LOG=debug`, request bodies are logged, and your prompts are in them. Credentials can appear too, so such logs must be kept private.

**"An endpoint without a typed method is out of reach."** `client.get`, `client.post` and the client's other HTTP verb methods can call undocumented endpoints, and client options such as retries continue to apply.